`claude plugin validate` reports what a Claude Code mod, a plugin that runs code inside Claude Code, is able to do. A mod that fails the command shouldn't be approved, because some failures don't stop the mod from loading. Run the check on Claude Code v2.1.323 or later, where a long list continues on more lines that carry the same label, and read every `hooks:` line (events received) and every `calls:` line (mods API methods used).

```bash
claude plugin validate ./some-mod
```